# Telling similar startup failure reasons apart

In the TypeScript Agent SDK, `startup_failure_reason` on `SDKResultMessage` explains why Claude Code declined to start, which lets an application present the fix in place of another attempt. It arrived with the requirement of Agent SDK v0.3.274 or later and has the type `SDKStartupFailureReason`. Claude Code puts it on the `error_during_execution` result written just before exit on a known startup failure, where totals are zeroed and `errors` contains the message. Setting `CLAUDE_CODE_STARTUP_FAILURE_RESULTS` to `1` in `env` gets the result for every value. Three pairs are easy to confuse.

**`managed_settings_invalid` and `remote_settings_required_unavailable`.** The first has three causes: unreadable managed policy settings, a pin that names no organization, or managed model restrictions that leave no permitted model for the Default option. The second has one: the organization requires managed settings, and they couldn't be loaded.

**`bypass_root` and `sandbox_required_unavailable`.** Both concern how the session is allowed to run. `bypass_root` follows a request for bypass permissions mode from a process running as root. `sandbox_required_unavailable`, on Agent SDK v0.3.314 or later, follows a sandbox that can't start in a session that requires one, for instance with `failIfUnavailable` on. Its `errors` text can finish with `Set sandbox.failIfUnavailable=false to allow unsandboxed execution.`

**`consumer_terms_review_in_terminal` and `consumer_terms_accept_on_web`.** Both involve the updated Consumer Terms and need Agent SDK v0.3.334 or later. They differ in where the signed-in user goes. For the first, the user opens a terminal and runs `claude` to review the terms. For the second, the user accepts them at the claude.ai URL given in the `errors` array.